**Detecting a declined request on the Claude Messages API**

An application that treats every HTTP 200 from the Claude Messages API as an answer will miss refusals, because a refused request also comes back with status 200. Looking for empty `content` is unreliable, since a refusal that arrives partway through leaves blocks behind. Checking for a `category` or an `explanation` fails too, as a refusal with no named category has `null` in both. The dependable signal is the stop reason, whose value on a refused response is this:

```json
{"stop_reason": "refusal"}
```